An early-career engineering professor is studying a chart of funders that Claude drew for him in a Claude.ai chat. One dot looks promising, and he wants its details without losing sight of how it compares with the others.

He can click it. Clicking any point on Claude's grant options chart makes Claude expand that grant: the full profile opens beneath, and the chart stays in place. Typing works too, and it lets him say which details matter:

```
The NSF CAREER dot — open it up. Deadline, page limits, what makes an application competitive.
```

If Claude supplied the chart's numbers because no spreadsheet was attached, he should confirm that dot on the program's own page before he starts writing the application.